**I assume that only programmers picked up Claude Code at Syracuse University. Is that so?**

No. Jeff Rubin, Syracuse University's Senior Vice President and Chief Digital Officer, said in Anthropic's customer Q&A that "it's not just developers using it." His example was one of the university's classroom development people, who doesn't know Python. That staff member shut his conference room door and started a Claude Code session to prototype control system software. It had been one week since Syracuse turned Claude Code on. Rubin said this was the kind of thing that makes you think, "Okay, this is real."